A platform can offer any Claude model with standard data retention without ZDR terms. Passing zero data retention (ZDR) on to end customers in promptable offerings is different: for certain models, the ZDR terms have to be in place first. Two questions go to the Anthropic account team here, which are whether the platform's models are affected and what the deadline is for setting up user profiles, the records that identify each end customer's requests.